A company with services in several languages may need every one of them to sign its requests to Claude in Amazon Bedrock (`bedrock-mantle`) with AWS SigV4. No single class name covers them all. The PHP service uses `MantleClient`, and the Ruby service uses `Anthropic::BedrockMantleClient`. Rust code relies on `bedrock_mantle::Client`, while C# code instantiates `AnthropicBedrockMantleClient`. Java supplies a backend named `BedrockMantleBackend`, and Go calls the function `bedrock.NewMantleClient()`. The standard SDK client is not a substitute in any of these languages, since it supports only bearer tokens on this endpoint.